**Q: I figured the project's copy of a plugin always overrides my personal one. So `.claude/skills/` beats `~/.claude/skills/`, correct?**

For skills-directory plugins in Claude Code, it is the other way round. When two of them share a manifest name in a terminal session, the copy under `~/.claude/skills/` in your home directory loads, and the project's `.claude/skills/` copy isn't loaded. Claude Code shows a row that says which path shadowed the project copy, so you can see where the winner lives. Both copies rank below an installed marketplace plugin or an enabled `--plugin-dir` plugin with that name, either of which would load ahead of them.